Imran manages cloud accounts for a travel agency. His Claude Code runners' network test passes everywhere except one line about `169.254.169.254`, and he already restricts the metadata service through a control in his cloud.

That result can be legitimate. The egress check script, `egress-check.sh`, used when setting up Claude Code's self-hosted Agent Proxy (public beta), tries to connect to several cloud credential addresses on port 80 and prints a `cloud credentials` line for each. Normally every line must start with `PASS` under the runner egress rule, the rule that limits what runners can reach.

If a cloud control covers metadata, though, a `cloud credentials` line can print `FAIL`. In that case Imran uses a different test: he checks that no credentials or token come back. The other lines still need to pass.